A release coordinator sees that one stage of the nightly pipeline is stuck while another failed for what looks like a one-off reason. He wonders whether Claude can look into both, stop the first and try the second again.

The CircleCI connector for Claude has seven tools for runs and workflows. For looking things up, there are `list_runs` and `get_run` for runs, `list_run_workflows` and `get_workflow` for workflows, and `list_workflow_jobs` for the jobs inside a workflow. Two more tools act on a workflow: `cancel_workflow` and `rerun_workflow`. These tools belong to the CircleCI MCP Server, a remote server hosted by CircleCI, so the coordinator can ask Claude in conversation to find the workflows, cancel the stuck one and rerun the failed one.